**Three checks compared: built assets, CORS headers and inline charts**

The `verify` skill in the copilot-kit-ag-ui demo, part of Anthropic's claude-quickstarts repository, tells Claude Code how to confirm changes to this Claude Managed Agents finance assistant. Three of its checks inspect three different places, and they differ in what they require.

| Check | What is inspected | Real credentials needed |
|---|---|---|
| Runtime URL | Files in `web/dist/assets` | No |
| CORS | Headers on an `OPTIONS` response | No |
| Visual tool | The chat at http://localhost:5173 | Yes |

The runtime URL check looks at build output. `VITE_COPILOT_RUNTIME_URL` is baked into the web app at build time, so the test is to set it during a build and then grep `web/dist/assets` for the URL:

```sh
VITE_COPILOT_RUNTIME_URL=... npm run build
```

The CORS (cross-origin resource sharing) check looks at a running server. The tester sends `OPTIONS` with an `Origin` header. Provided `ALLOWED_ORIGINS` is set, the server echoes `Access-Control-Allow-Origin` to allowed origins and sends none to the others.

The visual tool check looks at a live conversation, and it is the only one of the three that depends on real Anthropic credentials. `ant apply agents environments` is run once, `npm run dev` starts the development servers, and the app is opened at http://localhost:5173. A prompt such as "show me a growth projection for $500/month at 7%" triggers a visual tool, and the check passes when the chart renders inline in the conversation.